# How to check the side effects of a Claude API latency change

Latency levers come with conditions and costs. These steps cover four common changes to a Claude API application and what to inspect for each.

1. **Caching a long, repeated prompt.** Prompt caching comes first when the same long prompt is read on each call. Order the prompt with static content at the top, and confirm that nothing dynamic sits above the cache breakpoint, because such content reads cold. Then trim or defer whatever the task doesn't use. Measure seconds separately from dollars: on a short prompt, a large cost saving can come with a time gain too small to see.

2. **Removing model calls from an agent loop.** The options are prefetching data the application already knows, returning more per call, moving steps into code and programmatic tool calling. After adding a prefetch, time the first visible output, which can arrive later. After enlarging pages, look at `usage` for the added input tokens.

3. **Finishing a whole job sooner.** Run independent tasks concurrently or put several items in one request. Compare the resulting traffic with your rate limits, which become the bound. Run the eval on packed requests, since the model now reads something different.

4. **Cutting off or duplicating slow tasks.** A limit stops a long task, and each stop that fires costs an answer. A hedge launches a second attempt at a deadline, and you pay for that attempt on every task that gets that far.

For any of these, run the current setup twice on the eval. The gap between those two runs is the noise, and a smaller difference is reported as "can't tell". Without an eval, label the timings "quality not checked".